Each time a fishing-charter dispatch tool refreshes a captain's Slack token, it adds another stored login and resends the server address, app ID and secret. The developer would rather keep one entry and change only what is new.

Claude Managed Agents supports that: a credential in a vault (the store that sessions attach for MCP auth) is rotated in place. The Go update can carry just the new access token, expiry and refresh token:

```go
_, err = client.Beta.Vaults.Credentials.Update(ctx, credential.ID, anthropic.BetaVaultCredentialUpdateParams{
    VaultID: vault.ID,
    Auth: anthropic.BetaVaultCredentialUpdateParamsAuthUnion{
        OfMCPOAuth: &anthropic.BetaManagedAgentsMCPOAuthUpdateParams{
            AccessToken: anthropic.String("xoxp-new-..."),
            ExpiresAt:   anthropic.Time(time.Date(2026, time.May, 15, 0, 0, 0, 0, time.UTC)),
            Refresh: anthropic.BetaManagedAgentsMCPOAuthRefreshUpdateParams{
                RefreshToken: anthropic.String("xoxe-1-new-..."),
            },
        },
    },
})
```

The credential's ID follows `ctx` as an argument, and the vault's ID goes in the params as `VaultID`.